Auditing an MCP tool's schema before declaring it as a custom tool in Claude Managed Agents (beta) means looking in two places for two kinds of keyword. One search has to walk the whole tree, every property and every nested object, because a reference keyword such as `$ref` is refused at any depth. The other looks at the outermost level, where the combinators `oneOf`, `anyOf`, and `allOf` are refused. Both restrictions belong to the custom tool's `input_schema` field, which receives the MCP tool's `inputSchema`.